**Recovering from `error_max_turns` and `error_max_budget_usd`**

`error_max_turns` and `error_max_budget_usd` mark a Claude Agent SDK run that ended by hitting a limit. Such a session can be resumed by ID with a higher limit. A single-shot `query()` raises after yielding that error result, so the error must be caught before the resume call. This Python fragment, inside an async function, raises `max_turns` from 5 to 20:

```python
session_id = None
try:
    async for message in query(
        prompt="Analyze the auth module",
        options=ClaudeAgentOptions(max_turns=5),
    ):
        if isinstance(message, ResultMessage):
            session_id = message.session_id
except Exception as error:
    print(f"Session ended with an error: {error}")

if session_id is not None:
    async for message in query(
        prompt="Finish the analysis",
        options=ClaudeAgentOptions(resume=session_id, max_turns=20),
    ):
        if isinstance(message, ResultMessage) and message.subtype == "success":
            print(message.result)
```